**Crossing the perimeter is not the same as reading BigQuery data**

Which BigQuery datasets Claude can read from Claude Tag remains a matter of the dataset roles held by its service account, even after a perimeter has been opened, and those grants should stay narrow. Opening the perimeter confers no data access; it permits passage for requests authenticated as Claude's service account, solely toward BigQuery in one named project. That limited passage is the whole effect of the VPC Service Controls ingress rule for the Claude Tag BigQuery connector.